`defer_loading: true` marks a tool as deferred in a Claude API request. Adding such a tool does not fail the preserved-thinking prefix check, the test that the conversation before a replayed thinking block is unchanged, as long as nothing in the conversation has referenced that tool yet. The field is set on the tool's entry:

```json
{"defer_loading": true}
```

When reviewing a diff between two requests for edits that break thinking, an unreferenced deferred tool counts as harmless.